# Test plan: Claude Opus 5.6 on the Claude API and Amazon Bedrock

**Scope.** A logistics service calls Claude Opus 5.6 through both the Claude API and Amazon Bedrock. These integration tests pin down the rejections the client must expect.

**T1. Minimal request.** Send one short user message. A 400 saying "In order to access this model, your organization or workspace must have data retention enabled." points to configuration. Claude Opus 5.6 needs 30-day retention, like the Fable and Mythos models, unless Anthropic has authorized the organization to use this model with zero data retention (ZDR). On a cloud platform, 30-day retention may have to be switched on. Claude Opus 5.5 and Claude Sonnet 5.6 have no such requirement.

**T2. Earlier computer tool.** Declare `computer_20251124`. Expect a 400 on both platforms, as with Claude Sonnet 5.6. The test suite for Claude Sonnet 5.5 is no guide: Bedrock still accepts the earlier tool for that model, although the Claude API and Google Cloud reject it. Production code declares `{type: "computer_toolset_20260801"}`.

**T3. Borrowed thinking mode.** Send `thinking: {type: "between_tools"}`. Expect 400 `"thinking.type.between_tools" is not supported for this model.` Only Claude Sonnet 5.5 accepts that value.

**T4. Foreign schema keyword.** Put `nullable` in a structured-output or strict-tool schema. Expect a 400, since Claude Opus 5.6 and Claude Sonnet 5.6 allow only JSON Schema keywords.

**T5. Fast mode.** Send `speed: "fast"`. Expect a 400 unless the Fast Mode page lists it for the platform under test.

**T6. Unmatched output.** Feed the response handler the case where output never matches its schema. The Claude API returns a 200 with `stop_reason: "schema_enforcement_failed"`, and Bedrock returns a 400. The handler must treat both as the same failure.